**Why thread costs don't add up to the session total**

Adding the costs of all threads in a Claude Managed Agents session gives a number that does not exactly match the session's own total. Two things cause the gap in the Managed Agents beta: each thread's figure is rounded separately, and the charge for session running time is left out of thread figures. To judge how close a session is to its budget cap, rely on the session's `list_cost`. For a breakdown by thread, retrieve each thread and read `list_cost` and `active_seconds` from its `usage`.